Putting a string where the Claude API documents a list is possible in the Anthropic Java SDK, and the snippet below does it purely for illustration.

```java
MessageCreateParams params = MessageCreateParams.builder()
    .maxTokens(1024L)
    .addUserMessage("Hello, Claude")
    .model(Model.CLAUDE_OPUS_5_6)
    // A string in place of the documented list
    .stopSequences(JsonValue.from("STOP"))
    .build();
```

What makes it work is the `JsonValue` object handed to the parameter's own builder method, here `stopSequences`. On a Messages request the technique has three exceptions: applying it to `model`, `maxTokens` or a non-null `thinking` value makes `create()` and `createStreaming()` throw an `AnthropicInvalidDataException`.